**Position of launcher flags in `mcp-inspector`**

Launcher flags such as `--cli` must be the first arguments given to `mcp-inspector`, the Model Context Protocol (MCP) Inspector's binary. The launcher reads from the left and stops parsing at the first argument it does not own. That argument and everything after it go unchanged to the selected client (web, CLI, or TUI). In the command below, parsing stops at `node`, and the remainder is forwarded to the CLI.

```bash
mcp-inspector --cli node build/index.js --method tools/list
```